**I'd like to publish the MCP tunnel proxy's port so I can poke at it from my laptop. It checks who's calling, doesn't it?**

It does not. In the Claude Enterprise MCP tunnel stack, the proxy (`mcp-proxy`) performs no authentication of its caller. Whatever process can connect to it can get through to your MCP servers. In a Docker Compose deployment, three measures keep other processes away from it:

- Leave `ports` entries out of the Compose file entirely, which rules out publishing the port as you planned.
- Attach no other containers to the Docker network that Compose creates.
- Restrict who is able to run processes on the host.